A transcript or document set may be too large for a Claude model's context window, and heavy traffic may push an application toward its usage tier's rate limits. Knowing a request's size in advance helps with both concerns, since the prompt can be adjusted before it is sent. The Claude token counting endpoint, `/v1/messages/count_tokens`, supplies that size as an estimate that can be slightly off from actual usage.